**The default 28-hour ceiling on MCP tool calls in Claude Code**

About 28 hours is the longest total time that Claude Code allows a tool call to a Model Context Protocol (MCP) server when no limit has been configured. Anyone who wants a different ceiling for all servers at once, without editing each server's configuration entry, can supply a number of milliseconds in the `MCP_TOOL_TIMEOUT` environment variable. A `timeout` field on an individual server still overrides it.